# Timeline: planning a long C# data-migration agent

This plan follows one job on the C# SDK's tool runner (beta), the helper that runs tools when Claude calls them. It marks what has to be decided at each stage.

**Before the first request.** The job will outgrow the context window, so enable compaction at a token threshold: put an entry of type `compact_20260112` in the `edits` array of the `context_management` request parameter. Create the runner with two betas. `compact-2026-01-12` is required because the runner doesn't add it. `inline-tools-2026-09-15` is required for later tool changes, and the platform must accept it. Choose a model that supports mid-conversation system messages and tool changes.

**When the conversation reaches the threshold.** The API summarizes it, and the runner includes the summary in its later requests automatically.

**When copying ends and verification begins.** Call `RemoveTools()` for the copy tool and `AddTools()` for the checksum tool.

**When the operator changes the reporting rules.** Take over the message history and append a system message after that turn's tool results.

**What the plan avoids.** Rewriting content that the runner has already sent can fail in two ways:

- The runner uses a message thread by default where threads are available, and a thread forbids edits to the system prompt, the tools, and the fixed parameters. Creating the runner without a thread removes this restriction.
- On models with preserved thinking, an edit to the system prompt, the tools, or an earlier message invalidates the thinking blocks after it. A 400 error on the next request is possible even though the job never requested thinking. This cause is separate from threads.